**Long arguments and unusual paths: plugin-dev's suggested tests**

The command testing guide in plugin-dev's command-development skill (anthropics/claude-plugins-official) suggests two further edge-case groups for a Claude Code slash command. One is a very long argument, generated by having Python print the letter `a` 10,000 times. The other is a set of unusual file paths: current directory, parent directory, home directory, and a quoted path with spaces. `/cmd` represents the command under test.

```bash
> /cmd $(python -c "print('a' * 10000)")
> /cmd ./file
> /cmd ../file
> /cmd ~/file
> /cmd "/path with spaces/file"
```